**Making an ordinary method callable by a model**

A developer at a sailing club, Inès, already has a Java method that fetches the forecast for a pair of coordinates. Members keep copying its output into a chat window by hand, and she wants the assistant to run the method itself.

What she needs is a Model Context Protocol (MCP) tool: a function the LLM can call, with user approval. In a Spring AI Java MCP server (Java 17 or higher, Spring Boot 4.1.x or higher), she defines one by annotating the method with `@Tool` and a description:

```java
@Tool(description = "Get weather forecast for a specific latitude/longitude")
public String getWeatherForecastByLocation(
    double latitude,
    double longitude
) {
    // Returns the detailed forecast
}
```

The Spring AI `@Tool` annotation makes MCP tools easy to create and maintain. In the weather example, the method lives in a class annotated with `@Service`.